**Unit of measurement for preserved thinking**

Preserved thinking is measured in conversations that keep their reasoning, not in requests that pass. The feature is the Claude API's check of replayed `thinking` blocks on models such as Sonnet 5.5 and Claude Fable 5.1. For each conversation, two questions matter: did it break, and at which turn? Counting by request inflates the damage, as one stale block fails on every later request that carries it. Only the conversation-level figure reveals whether a fix worked.